**How the Microsoft 365 connector divides Outlook write access**

The Microsoft 365 connector is the Anthropic-hosted integration that lets Claude act in Outlook, SharePoint, OneDrive and Teams through user-delegated permissions. When an organization enables write tools, Claude can send and organize email, manage drafts and calendar events, update mailbox settings, create and update files in OneDrive and SharePoint, and send Teams messages. In Teams it can't change settings, memberships or permissions. For work or school accounts, the Outlook write tools fall under four Microsoft Graph permissions.

**Mail.Send** covers sending: `outlook_send_mail` sends an email as the user, `outlook_forward_mail` forwards an existing message, and `outlook_send_draft` sends an existing draft. No write tool supports attachments, so sending, forwarding and drafting all reject a message that has one.

**Mail.ReadWrite** covers three groups:

- Drafts: `outlook_create_draft`, `outlook_create_reply_draft`, `outlook_create_reply_all_draft`, `outlook_update_draft`, `outlook_delete_draft`
- Deleting and restoring: `outlook_trash_thread`, `outlook_untrash_thread`, `outlook_batch_delete_messages`
- Categories on messages: `outlook_modify_labels` (one message), `outlook_modify_thread_labels` (a thread), `outlook_batch_modify_labels` (multiple messages)

**MailboxSettings.ReadWrite** covers the mailbox's configuration. `outlook_create_label`, `outlook_update_label` and `outlook_delete_label` create, rename or recolor, and remove categories in the master list. `outlook_set_vacation` sets the automatic-reply (out-of-office) message, while `outlook_create_filter` and `outlook_delete_filter` create and delete inbox rules.

**Calendars.ReadWrite** covers `outlook_create_event`, `outlook_update_event`, `outlook_delete_event` and `outlook_respond_to_event`, which accepts, declines or tentatively accepts an invitation.

Two boundaries are easy to miss. Writing a draft needs Mail.ReadWrite, but sending that draft needs Mail.Send. Defining a category needs MailboxSettings.ReadWrite, but applying it to a message needs Mail.ReadWrite.